**Reading the result of MCP tunnel release verification**

Release verification for a Claude Enterprise MCP tunnel uses cosign to check the signature and provenance of three artifacts: the Helm chart, the `tunnel-gateway` image, and the `tunnel-client` image. When all three pass, the release is deployed by the digests that were verified, and it can be copied to a private registry if the organization uses one. When fewer than three pass, the release must not be deployed.